A seed-swap mailing service needs two things from each new member: who they are and an address for shipment notices. Its founder wants to know what to request and what members will be shown when they log in with a Claude account.

Sign in with Claude, a Beta Service, takes these requests as scopes, separated by spaces in the authorization URL's `scope` parameter. The entry in the Python query dict is:

```python
"scope": "openid email",
```

That value asks for the user's identity and email address. The approval page then lists **Confirm your identity** and **Share your email address**, and it doesn't ask for an organization for these scopes. The member's name isn't included. If the service later wants names for its shipping labels, it adds `profile`, making the value `openid email profile`.